A new pricing tool should be tested on its own first, and only afterward opened up for Claude to call from scripts. Once programmatic tool calling is enabled on the Claude API, a log of every tool call and every result lets you trace how the workflow unfolded. If a logged call leaves you unsure whether it came from Claude's code, one piece of data confirms a programmatic call: the `caller` field.